Receiving `session.error` while a dynamic workflow run is open doesn't mean that the run is over. Claude Managed Agents (beta) sends this event on the stream of the failing thread when something the session depends on fails, namely the model, an MCP server or credentials. The run ends only if two things follow: the failure makes one of the run's threads fail, and the workflow lets that thread failure end the run. In that case `workflow_run.status_ended` reports `result.error.type` as `program_error`.